**A locked display and what to send back**

With the display locked or unavailable, your application has no image to return for Claude's screenshot call. The call gets an answer anyway: a short text explaining the failure, tied to the call's ID and labeled with the toolset name. In Python, the user message can be built as follows:

```python
message = {
    "role": "user",
    "content": [
        {
            "type": "tool_result",
            "tool_use_id": "toolu_01A09q90qw90lq917835lq9",
            "toolset_name": "computer",
            "content": "Error: Failed to capture screenshot. Display may be locked or unavailable.",
            "is_error": True,
        }
    ],
}
```

What marks this as a failure in Claude Platform's computer use toolset, `computer_toolset_20260801`, is the `is_error` field.